Someone who ships through an EasyPost account and wants to handle that shipping from inside Claude can connect the account with a plugin from the Claude marketplace. Once the account is linked, shipping is managed by asking Claude in the conversation. The plugin that does this is named EasyPost, and it is presented under the line "Make smarter shipping decisions, instantly."